**A 45-day range or two days of per-minute data**

Forty-five days of Claude usage takes at least two requests, because each may span 31 days at most. Per-minute (`1m`) buckets lower the cap to 24 hours, so 48 hours at that resolution also takes two. History has a floor as well: the start can't precede January 1, 2026, or lie more than 456 days back. These limits on `starting_at` and the span come with the beta Usage and Cost Analytics API, which also demands `ending_at` alongside `time_bucket_width`. The legacy Usage and Cost API takes any date range.